A junior corporate counsel has been asked to get the team's assistant ready for a transaction that just kicked off. He wants to know what to collect beforehand so he can answer everything in one sitting.

He will be running the per-deal setup of the corporate-legal plugin from Anthropic's claude-for-legal repository, `/corporate-legal:cold-start-interview --new-deal`, which belongs to the M&A module. The cold-start-interview skill has Claude ask for:

- the deal code name
- the side for this deal, buy-side or sell-side, which may differ from the house default
- the target or acquirer name
- the VDR (virtual data room) location, as a folder path or URL
- the deal lead's name
- the signing date and close date, if known
- any deal-specific threshold differences
- the outside counsel firm and lead contact for this deal

The interview covers only this deal, because the house approach comes from the plugin config.